**Release checklist for a service that adopts async tools**

Run through these items before shipping an agent that uses async tools on the Claude Messages API. With this feature, your application replies to a slow custom tool call with a running result (a `tool_result` whose `status` is `"running"`), declares the `wait_20261101` wait tool, and sends the real outcome later as a late result.

1. **Organization eligibility.** Find out whether the organization has HIPAA readiness enabled. If it does, async tools aren't available, and any request carrying the wait tool, a running result or a late result fails with a 400 error.

2. **Model capability.** If the model name comes from configuration, check it at startup. On the Claude API, read `capabilities.async_tools.supported` for that model from the Models API. This check is the way to handle a model released after the published list of supported models, which starts at Claude Opus 4.8.

3. **SDK version.** Confirm that the build uses the latest Anthropic SDK. That version defines the types for the `status` field and for the wait tool, and an older installation may not have them.

4. **Processing path.** Make sure that these conversations never go through batch processing or compaction on demand, since async tools are unavailable with either. Flag any use of the `thread` field, server tools, the MCP connector, programmatic tool calling or server-side fallback, because each has limits in combination with async tools.

5. **Retry setting.** Raise the client's retries above the SDK default of 2, for example with `max_retries=10` in Python. At the default, a short API overload can end the tool loop within seconds, and cleanup code in the loop's `finally` block then stops jobs that are still running.